**I assume that updating a deployment in the Claude API's beta Deployments API is a PUT or a PATCH on its URL. Is that right?**

No, the update is a POST. The beta Deployments API changes an existing deployment through `POST /v1/deployments/{deployment_id}`, where `{deployment_id}` stands for the ID of the deployment you want to modify. To read a single deployment rather than change it, send a GET to that same path.

```
GET  /v1/deployments/{deployment_id}    (Get Deployment)
POST /v1/deployments/{deployment_id}    (Update Deployment)
```

So retrieval and update share one URL and differ only in method. Be careful to include the ID when updating, since a POST to plain `/v1/deployments` is the Create Deployment call.